During sprint planning at a fitness-studio software company, someone adds a ticket titled "Handle expired access tokens." The team's agent moves class bookings around through an MCP tool that signs in with OAuth, and the engineers assume they must write code that swaps old tokens for new ones.

With Claude Managed Agents, currently in beta, that ticket isn't needed for credentials kept in a vault. A vault holds stored OAuth credentials, and a session points to it through the `vault_ids` parameter at creation. For those credentials, Anthropic manages token refresh on the developer's behalf.

The team's remaining work is setup: create the vault, register the booking service's credentials in it, and pass the vault's ID when each session is created, for example `vault_ids=[vault.id]` in the Python SDK's `client.beta.sessions.create` call.